**My team says we can't build a classifier until we've labeled far more data, and our routing rules are messy anyway. Is an LLM even worth trying at this stage?**

Your situation is the one where an LLM is worth trying. The Claude Cookbook guide "Classification with Claude" (published May 19, 2024) says that large language models have done well on classification problems where traditional machine learning systems struggle. It names two cases: problems with complex business rules, and problems with low-quality or limited training data. You have described both.

The guide's own example shows how small the data set can be. Its insurance support ticket classifier, which calls `claude-haiku-5-5` through the Python `anthropic` package, works from 68 synthetically generated labeled training examples across 10 categories.